A team lead inheriting a Windows meeting-capture codebase wants to follow a walkthrough for pulling raw video out of Zoom, but first needs to know which release it was written against so she can compare it with what the team has installed.

The Zoom plugin's raw video capture guide, part of Anthropic's knowledge-work-plugins repository, states in its "Last Updated" line that it is based on Zoom Windows Meeting SDK v6.7.2.26830.

That number is the guide's reference version, which is different from the minimum versions it gives for individual features. Raw recording needs SDK 5.9.0 or later. Raw streaming needs 5.11.0 or later for a host and 5.12.8 or later for a non-host. Requesting local recording permission needs 5.13.5 or later. The lead can check her installed SDK against those minimums and against v6.7.2.26830.